To get WebSocket traffic from a prefixed public URL to a Zoom Realtime Media Streams (RTMS) backend listening on port 3000, nginx needs a rule that maps the prefixed path onto the backend's `/rtms-socket` path. With `/my-app` as a placeholder prefix and `YOUR_RTMS_BACKEND_HOST` as a placeholder host, the rule looks like this:

```nginx
location /my-app/rtms-socket {
    proxy_pass http://YOUR_RTMS_BACKEND_HOST:3000/rtms-socket;
    proxy_http_version 1.1;
    proxy_set_header Upgrade $http_upgrade;
    proxy_set_header Connection "upgrade";
}
```

The Zoom plugin's RTMS quickstart in Anthropic's knowledge-work-plugins repository presents this block as its nginx WebSocket proxy.